**Setup defaults for Claude Code plugin evals, and how to change them**

A plain eval run leaves each case's `scaffold_script` unexecuted, keeps the first-run trust prompt, and uses `record` mode for MCP server mocks. In CI, where you want the trust prompt skipped, add `--trust-plugin`. When cases should have their scaffold scripts executed, add `--scaffold`. To switch the mock mode from `record` to its only other value, pass `--mocks off`. All three attach to `claude plugin eval`, which has required Claude Code v2.1.269 or later as its minimum version.